**Q: I'm designing an orchestrator that farms work out to several helper agents at once. How well does Claude Fable 5 hold up in the coordinator seat?**

Delegation and collaboration is one of its listed gains over Claude Opus 4.8. Subagents are the helper agents that a coordinating agent hands work to, and Claude Fable 5 is significantly more dependable at dispatching them in parallel and at sustaining them once they are running.

The improvement extends past the initial handoff. Claude Fable 5 reliably manages ongoing communication with subagents that run for a long time, and also with peer agents. If you judged this kind of design by how Claude Opus 4.8 coordinated, test it again with Claude Fable 5.